A project's current pytest options must survive the upgrade to `anthropic` Python SDK 1.x. When the test suite needs `httpx` aliased to the `httpx2` fork, the module `tests/_alias_httpx.py` holds `import httpx2` and `httpx2.alias_httpx()`, and pytest has to load it early. Whether the configuration lives in `pyproject.toml`, `tox.ini`, `setup.cfg` or `pytest.ini`, merge the plugin flag into the `addopts` already present and do not overwrite it. The flag to merge is `-p tests._alias_httpx`.